**A partial result presented as complete in Slack**

Suppose a result in Slack is stated with certainty, yet it came from a single source or a single date range and leaves out the rest. This is the incomplete answer, the kind of mistake seen most often from Claude Tag, Anthropic's Claude app for Slack. Claude reports the part it looked at as though nothing else existed. Certainty in the wording is no guarantee, because Claude Tag can be wrong even when it sounds sure.